**Which Claude products reached the Free plan when they left beta**

Every Claude plan, the Free plan among them, gained access to three products when Anthropic ended their beta period. A paid subscription was therefore not a condition for using them. The three were Claude Docs, Claude Slides, and Claude Design, which Anthropic's changelog described as "now out of beta and available on every plan, including Free."